**Q: On self-hosted Claude Managed Agents 0.18.0 I have `x_api_key` under `inference.headers`. It's spelled with underscores, so it's a different name from `x-api-key` and 0.20.0 shouldn't care, right?**

Release 0.20.0 does care. It differs from 0.18.0 in that it treats each underscore in an `inference.headers` name as a hyphen, which turns `x_api_key` into `x-api-key`. That name is reserved, and the 0.20.0 server won't start when a custom header has a reserved name. Delete the entry.

Repeated names stop startup too. If two of your custom header names are identical apart from `_` versus `-`, 0.20.0 reads them as the same header, so drop one and keep the other. Go through the whole `inference.headers` list with both checks before starting the new release.